**Q: I was hoping to look back at how a control's attestation changed over the year. Anthropic keeps the older versions, right?**

It keeps the latest one. For each security control on the Security posture page in claude.ai, Anthropic stores the most recent attestation in two parts: the fields (such as the value, the time, and the attesting account) and the comment (the written answer saved with it).

When someone attests to the control again, the new fields replace the old ones, unless the save is refused. The comment is handled differently: it can be kept, replaced, or deleted. The Activity Feed can hold a separate record of who attested, which survives the replacement, but that record never includes the comment.